# Three Ways to Personalize Claude

Claude gives users three personalization features: Instructions for Claude, project instructions and skills. All three help Claude understand a person and meet that person's needs, but each has its own purpose. The clearest way to tell them apart is by where and when they take effect.

**Instructions for Claude** have the widest reach. They are account-wide settings in which a user writes the general instructions that Claude should consider when responding. Whatever is entered there applies to every conversation the user has with Claude, whatever the subject.

**Project instructions** are narrower. They tell Claude about the specific context and requirements of one particular project, and they apply only to chats within that project. A note written in the instructions of a project about a kitchen renovation does not apply to a chat held outside that project.

**Skills** are defined by what they add. A skill brings a specific behavior or capability into conversations with Claude. It can customize the way Claude communicates, apply specialized expertise, or define a repeatable behavior that the user activates on demand.

Nothing forces a choice of only one feature. Instructions for Claude, project instructions and skills work independently, and they also work in combination. One user might fill in only the account-wide setting. Another might keep general preferences in Instructions for Claude, describe a research effort in project instructions, and activate a skill whenever a response needs a particular format.